`'managed-agents-2026-04-01'` is the value placed in the `betas:` array when PHP code lists the files of a Claude Managed Agents session. It accompanies a second named argument, `scopeID:`, which holds the session ID, for example `'sesn_abc123'`. Both go to `list()` on the beta files client of the Claude PHP SDK, `$client->beta->files`, and the listed files are found in the result's `->data` array.

```php
$files = $client->beta->files->list(
    scopeID: 'sesn_abc123',
    betas: ['managed-agents-2026-04-01'],
);
```